**Waiting clients and shrinking tool lists after a move to Claude Sonnet 5.6**

A client that sits waiting for text needs progress display and protection from timeouts once it calls Claude Sonnet 5.6, and so do setups built on LiteLLM or on streamed thinking summaries. Agents deserve attention too, whichever Sonnet or Haiku model they ran on before. Test the ones that clear tool results. For those that take a tool away partway through a conversation, the Messages API mechanism to use is the `tool_removal` block.